**Q: Our log designates practically everything. If the privilege-log-review skill notices, it'll trim the log down for us, right?**

It won't trim it. Step 3 of the privilege-log-review skill in Anthropic's claude-for-legal litigation-legal plugin surfaces an over-designation pattern for the attorney, but narrowing the log is the attorney's call. The reason given is that under-designation waives privilege while over-designation is correctable. The same step looks for two other patterns across the log. One is a repeating issue that a single decision can settle, such as the same third party on 50 entries, where one decision resolves 50 flags. The other is under-description: descriptions so vague that a court would order in camera review, meaning the court examines the documents itself.